One test keeps failing for a houseplant identification app that searches the web through the Claude API with `web_search_20260318`. The test asserts that every code output block in a response has a `stdout` field, and some responses have none.

The assertion is too strict. A `code_execution_tool_result` block carries code execution output and is possible when another tool in the request lists code execution in its `allowed_callers`, which `web_search_20260209` and later do by default. Inside that block there can be an `encrypted_code_execution_result`, and this result has `encrypted_stdout` instead of `stdout`.

The test, and the app code behind it, should first check whether the block holds an `encrypted_code_execution_result`. When it does, the field to expect is `encrypted_stdout`, and the missing `stdout` is normal.